Lucas records screencasts of himself coding with Claude Code. Now and then a question asking him to rate the session appears mid-take, and he has to cut it out in editing.

That question is the "How is Claude doing?" session quality survey. Claude Code stops showing these surveys when the environment variable `CLAUDE_CODE_DISABLE_FEEDBACK_SURVEY` is set to `1`. Lucas records on Windows CMD, so he runs:

```batch
set CLAUDE_CODE_DISABLE_FEEDBACK_SURVEY=1
claude
```

This lasts for the terminal session. For every session, he would run `setx CLAUDE_CODE_DISABLE_FEEDBACK_SURVEY "1"` and open a new terminal.

The variable disables the surveys outright. Someone who wants to set a sample rate for them instead should use the `feedbackSurveyRate` setting.